# Voice and Tone Compared in the Brand Voice Plugin

The guideline template in the Brand Voice plugin, which Tribe AI built for Claude Cowork, separates two ideas with one principle: "Voice is constant. Tone flexes by context."

**Voice** is recorded in the "We Are / We Are Not" table, where each attribute of the brand is set beside a counterpart to avoid. The template treats that table as the foundational anchor of brand identity and says that voice does not shift with the channel or the audience.

**Tone** is recorded in the Tone-by-Context Matrix, which adjusts three dimensions: formality, energy and technical depth. It lists eight contexts, namely cold outreach, discovery calls, demo/presentation, enterprise proposal, follow-up email, social media, customer success and internal comms. Five of them show how far tone can move:

| Context | Formality | Energy | Technical Depth | Key Principle |
|---|---|---|---|---|
| Demo / presentation | Medium-High | High | High | Show, don't just describe |
| Enterprise proposal | High | Medium | High | ROI and precision |
| Social media | Low-Medium | High | Low | Brevity and personality |
| Customer success | Medium | Warm | Medium | Empathy and competence |
| Internal comms | Low | Medium | Varies | Authentic, less polished |

Enterprise proposals and internal comms share medium energy but sit at opposite ends on formality, at high and low. Demos and social media posts are both high in energy, yet a demo calls for high technical depth while a post calls for low. Two cells fall outside the low-to-high scale: energy for customer success is "Warm," and technical depth for internal comms is "Varies." Across all of these rows, the "We Are" attributes stay the same.